**Q: Someone told me I need Guzzle in streaming mode to read Managed Agents events from PHP. What exactly do I construct, and where do I plug it in?**

Build a Guzzle client with the `stream` option set to `true`, then hand it to the individual request through `requestOptions`, under the key `transporter`. The Anthropic `Client` itself stays unchanged.

```php
$streamingClient = new GuzzleHttp\Client(['stream' => true]);

$stream = $client->beta->sessions->events->streamStream(
    $session->id,
    requestOptions: ['transporter' => $streamingClient],
);
```

`streamStream()` is the PHP SDK's beta method for opening a Claude Managed Agents session's event stream. It needs this transporter because the default buffered client never returns on an open-ended stream. Guzzle is installed together with the SDK:

```bash
composer require "anthropic-ai/sdk" "guzzlehttp/guzzle"
```